**Code review: a story generator streaming from Claude Opus 5.6 in Python**

The change under review streams a story through the Claude API Python SDK. According to its description, the next step is to display the text live and save the complete message afterward.

```python
for event in client.messages.create(
    model="claude-opus-5-6",
    max_tokens=64000,
    messages=[{"role": "user", "content": "Write a story"}],
    stream=True,
):
    print(event.type)
```

**Comment 1: valid call, wrong fit.** `messages.create()` with `stream=True` gives a raw event iterator. Its advantage is lower memory use, and it suits code that wants nothing beyond the events. This feature wants more than that.

**Comment 2: nothing here collects the message.** In this form the SDK performs no final-message accumulation. Saving the finished story would mean writing our own assembly logic.

**Comment 3: switch to the recommended helper.** `messages.stream()` accumulates state while it reads. It exposes `text_stream` for live text chunks and `get_final_message()` for the accumulated message, which covers both requirements:

```python
with client.messages.stream(
    model="claude-opus-5-6",
    max_tokens=64000,
    messages=[{"role": "user", "content": "Write a story"}]
) as stream:
    for text in stream.text_stream:
        print(text, end="", flush=True)
    message = stream.get_final_message()
```

**Comment 4: if this moves into async code.** The display loop carries over with an async client and two keyword changes:

```python
async with async_client.messages.stream(
    model="claude-opus-5-6",
    max_tokens=64000,
    messages=[{"role": "user", "content": "Write a story"}]
) as stream:
    async for text in stream.text_stream:
        print(text, end="", flush=True)
```

Requesting changes for comments 2 and 3.